**Refreshing AWS SSO or corporate identity credentials automatically**

People who reach Amazon Bedrock through AWS SSO or a corporate identity provider can have Claude Code renew their credentials automatically. The configuration lives in the Claude Code settings file, and there are two settings to choose from, which fire at different moments. For a command that should run only once credentials have expired, the setting is `awsAuthRefresh`. For a command that supplies credentials whenever a session begins or credentials reload, regardless of whether the existing ones still work, the setting is `awsCredentialExport`.